**Q: Got my Datadog keys. Where do I plug them into Claude Tag?**

As an admin, follow these steps:

1. Open **Organization settings > Claude Tag > Claude's connectors**.
2. Click **Add**.
3. Pick the Datadog entry for the site your Datadog account is on, since a key works only against its own site.
4. Fill in the form with the API key and the Application key.
5. Click **Connect** to save.

Before step 5, note that the first credential you add for a service from this tab is on in every workspace and channel the moment it's saved. Sort out any narrower reach first.